Under one roof, a property-management software company runs three things on Claude Platform: a staff coding helper, a background job that labels maintenance requests for landlords, and an open chat assistant that client firms type into. The developer hopes that one safeguards approval handles all of them.

An application for Enterprise Frontier Safeguards (EFS, in beta) covers two of the three. The coding helper is internal use, so it is covered. The labeling job is not a promptable offering, a product where outside people prompt the model and get open-ended responses, so it is covered too, and EFS is set up with one user profile for the whole application. The chat assistant is a promptable offering and is not covered. Each client must apply for EFS or for Legacy zero data retention (Legacy ZDR), unless Anthropic lets the company check eligibility itself.